**Besides the actions themselves, is anything compulsory in a custom driver for Claude's browser use tool?**

Yes: the state report. Every driver built on the browser toolset class (beta in Anthropic's Python and TypeScript SDKs) must report all open tabs and what changed since the previous report. Anthropic's example takes both from `backend`, a wrapper around your automation library: `tabs` comes from `backend.tabs()`, and `state_changes` from `backend.drain_changes()`, spelled `backend.drainChanges()` in TypeScript.

Python supplies the report by defining the `_browser_state` method, which returns a `BetaBrowserState`. TypeScript supplies it as the `browserState` option in the constructor's `super` call:

```typescript
super({
  ...options,
  browserState: () => ({
    tabs: backend.tabs().map((tab) => ({
      tab_id: tab.id,
      title: tab.title,
      url: tab.url,
      active: tab.id === backend.active
    })),
    state_changes: backend.drainChanges()
  })
});
```